The desktop extension allowlist in Claude Desktop, available to Owners and Primary Owners of Team and Enterprise plans, is disabled by default. An organization Owner has to switch it on manually. Until that happens, users can access all desktop extensions in the registry, the in-app catalog of available extensions. Activating the allowlist blocks all desktop extensions by default, and the Owner then adds only the ones that the team needs.